**Telling a broken formula from a real reserve movement**

A changed reserve number may come from a workbook error or from a real movement, and only the error needs fixing. In Claude Academy's Personal Auto BI example, the $9.6M rise in IBNR reserves was treated as a real movement to explain in the filing. A hard-coded development factor, a cell pointing at the wrong column, and an updated tail factor that wasn't flowing through to the calculation were treated as errors, each listed with its cell. Claude's reserve review brief keeps these two groups apart.